**Q: I've worked with Jira descriptions as JSON before. I believe Confluence's JSON format uses the same building blocks, so content can move between them. True?**

True. The `confluence-api` skill reference in Anthropic's `claude-tag-plugins` repository states that ADF, which Confluence Cloud exposes as the `atlas_doc_format` body format, uses the same node types as Jira descriptions. Examples are `doc`, `paragraph`, `heading`, `bulletList`, `codeBlock`, `table` and `panel`. Because of that overlap, content can round-trip between Confluence and Jira.

One handling detail applies on the Confluence side: the `atlas_doc_format` value is a JSON string containing the ADF document, so it is parsed again after reading and sent as a JSON-encoded string when writing.